**Overhead to expect when Claude Code handles permissions automatically**

Three things may be affected, to a small degree, when Claude Code makes permission decisions for the user: the number of tokens consumed, the cost, and the latency of tool calls. Anthropic phrases this as a possibility and describes the impact as small. The note belongs to auto mode, the permissions mode Anthropic introduced on March 24, 2026.